# How to provision a CI service account with the Claude Admin API (Python)

A service account is a non-human member of a Claude Console organization, meant for CI jobs and backend services. These steps use `client.beta.organization` in the Python SDK (`anthropic>=1.1.0`).

**1. Log in with OAuth.** Service account endpoints accept only the `org:admin` OAuth credential and reject an Admin API key. Run `ant auth login --profile admin --scope org:admin`, then construct `client` with `profile="admin"`.

**2. Define a retry helper.** An object created seconds ago can briefly return 404 from the service account endpoints. This Claude Cookbook helper sleeps between attempts and re-raises on the last one.

```python
import time
import anthropic

def retry_on_not_found(call, attempts: int = 6, delay: float = 5.0):
    for attempt in range(attempts):
        try:
            return call()
        except anthropic.NotFoundError:
            if attempt == attempts - 1:
                raise
            time.sleep(delay)
```

**3. Create the account and grant a workspace role.** Here `workspace` is an existing workspace object.

```python
service_account = client.beta.organization.service_accounts.create(
    name="ci-research",
    description="Deploy pipeline for the research team",
)
grant = retry_on_not_found(
    lambda: client.beta.organization.service_accounts.workspaces.add(
        service_account.id,
        workspace_id=workspace.id,
        workspace_role="workspace_developer",
    )
)
```

The `name` must be unique in the organization and use only lowercase letters, digits and hyphens. In the Cookbook's run, which also passed only a name and a description, the new account had an ID beginning with `svac_` and an `organization_role` of `developer`. The grant is wrapped in the helper because it references an account that is moments old.

**4. Let the pipeline authenticate.** Workload identity federation avoids storing a secret in CI. Register the CI provider as a federation issuer, then add a rule that maps the provider's OIDC tokens to the service account.